Aiko is scripting an image build for Debian VMs that will run Claude Code sessions, and she has been pasting a version number into the script by hand each time. She wants the build to find the release to install.

In the example setup for a Claude Code self-hosted runner on a Linux VM, used with the self-hosted Agent Proxy (public beta), the release is looked up as root on the runner's VM:

```bash
CLAUDE_CODE_VERSION=$(curl -fsSL https://downloads.claude.ai/claude-code-releases/latest)
```

Next, in the same shell where that variable was set, she runs the commands from the `RUN` lines used to build the runner image. Those commands install `/usr/local/bin/claude` owned by root, which is the path that the example runner unit starts.

These commands are for Debian or Ubuntu on x86-64. To update Claude Code on the runners later, Aiko rebuilds the VM image.